`instagram-content-experiments` is the planning skill in Instagram Insights – Automations.app, a Claude marketplace plugin for professional Instagram accounts. According to the plugin's listing, it plans experiments for three formats: Instagram Reels, Stories and carousels. The plans are grounded in Insights, meaning the account's Instagram analytics data. Like the other skills in the plugin, it is read-only.